**One shell tool in the request, two places to run code**

A developer counts a single execution tool in a Claude API application, the client-side shell, and sees no reason to explain environments in the system prompt. That count can be off by one. Code execution gets enabled automatically by certain other tools, and it runs in Anthropic's sandbox without sharing state with the shell. The tools responsible are web search and web fetch. After adding either, instructions that separate the sandbox from the shell matter more than usual.